# Decision guide: rename, switch argument, or rewrite?

When upgrading the Anthropic Python SDK from `0.x` to version 1, the size of each fix depends on what was removed. These cases show how to sort the work.

**Rewrite the call when the feature itself is gone.** Code that uses `anthropic.HUMAN_PROMPT` or `anthropic.AI_PROMPT` was building prompts for the legacy Text Completions API. Version 1 removed `client.completions.create()` and both constants, and offers no substitute constant. Every current model is served through the Messages API, so port the request to `client.messages.create()`.

**Switch the argument when the method stayed but a usage was dropped.** On the low-level `client.get/post/put/patch/delete` methods, choose by payload:

| Payload | Argument |
| --- | --- |
| Data to be sent as JSON | `body=`, always JSON-serialised |
| Raw `bytes` | `content=` |
| An iterator for a streaming upload | `content=` |

Passing `bytes` as `body=` was tolerated with a deprecation warning in `0.x`. The version 1 form is:

```python
client.post("/v1/example", content=b"raw payload", cast_to=httpx2.Response)
```

Here `httpx2` is the fork of `httpx` that version 1 uses for HTTP.

**Rename when a successor exists.** `BetaBase64PDFBlockParam` becomes `BetaRequestDocumentBlockParam` in `anthropic.types.beta`, and `READ_MAX_BYTES` becomes `DEFAULT_MAX_FILE_BYTES` in `anthropic.lib.tools.agent_toolset`.

Running `pyright` or `mypy` after the upgrade flags almost all of the version 1 breaking changes, which gives a list to sort into these three groups.